**Q: I've been writing backend services for years, and checking code for security problems by hand takes up a lot of my week. Does Claude Code have anything that automates it?**

It does. Claude Code offers automated security reviews. Claude Code is Anthropic's product for using Claude in your terminal to write, review, and ship code, and automated security reviews are the capability to look at when the review you want is about security. The Claude Help Center explains them in "Automated security reviews in Claude Code." There is also a feature named Code Review that can be set up for Claude Code, and it is covered in a different article.